A project coordinator spends her day in Jira and Confluence and has noticed an assistant inside those apps. She wonders what it is for and which AI model answers her.

The assistant is Rovo Chat, Atlassian's in-app assistant, which helps customers move work forward inside Jira, Confluence and the rest of the Atlassian suite. Anthropic's Atlassian case study says Rovo Chat serves millions of users and uses Claude as a base agent model. Claude is one of its models, so she should not assume it is the only one. Atlassian has exposed thousands of tools and skills, and Rovo Chat chooses the right ones from among them for the work at hand.